**My datasets are huge and I need a GPU. What's the right setup in Claude Science?**

Connect a server or cluster. For large files, large jobs, or GPU work, Claude Science (beta) in Claude can use a connected machine instead of the virtual machine that the Claude desktop app uses by default on a Mac or Windows PC.

The machine you connect can be your own. If you connect your Apple silicon Mac or Linux computer the same way you would connect a server, Claude works with large files where they already sit and can use that computer's GPU. A Mac needs extra setup for the GPU. On Windows, you connect to Windows Subsystem for Linux (WSL). On Team and Enterprise plans, these connection options aren't available to every organization yet.